**`organization_ids` for project reports with a parent key**

`organization_ids` lists the organizations for a Usage and Cost Analytics API request, and it fixes one `400` error in project reports (beta). That error occurs when a request groups or filters by project with a parent organization's key and one of the organizations it reads has no access to project tags. List the other organizations in the parameter; the remaining rules for parent organizations still apply.

| Tool | Name |
| --- | --- |
| curl | `organization_ids[]` |
| Java | `organizationIds` |
| PHP | `organizationIDs` |
| C# | `OrganizationIds` |
| Go | `OrganizationIDs` |